Changing how students are assessed, and showing faculty how to do it, was the response to AI cheating worries offered in Anthropic's Q&A on Syracuse University. The reasoning was that an instructor who simply assigns a paper, with a prompt like "write me a paper on this aspect of World War II," is "begging for people to use AI to answer it." That view came from Jeff Rubin, the university's Senior Vice President and Chief Digital Officer, who led its rollout of Claude to students, faculty and staff.